**I've built event-driven UIs before, so my guess is that a Zoom Video SDK app on Android updates its screen from SDK events, like people coming and going or toggling their video. Have I got that right?**

Yes. The Zoom plugin's Android Video SDK skill, part of a partner-built Claude plugin in Anthropic's knowledge-work-plugins repository, has the app bind SDK events to UI state. The events it names are user join, user leave, and changes to video, audio and share. Audio and share changes therefore belong alongside the two cases you mentioned. This binding is the third of four steps in the skill's primary implementation path, coming after the app initializes the SDK and joins a session by `sessionName` and token.